A job-board company stores each month's Claude cost once, marks the record as locked, and never queries that month again. Its developer asks which day of the following month is safe for locking.

The Usage and Cost Analytics API, currently in beta, has no such day. Values can change later, and there is no fixed date after which a month is final. A sturdier design overwrites stored rows on each pull and saves the response's `data_refreshed_at` timestamp beside them, so readers know which refresh a figure came from.

The loader also needs a branch for one special response:

```json
{
  "data": [],
  "data_refreshed_at": null
}
```

This abbreviated example shows an empty `data` list with a `null` timestamp, which means no data is available for any part of the requested range. The loader should record it as unavailable rather than as zero spend.